Working at practice level, with no client matter selected, is represented in Anthropic's litigation-legal plugin (claude-for-legal repository) by this line in the practice-level CLAUDE.md:

```
Active matter: none — practice-level context only
```

Claude is instructed by the `matter-workspace` skill to get the user's confirmation when it puts that value in place. The subcommand for reaching this state is `/litigation-legal:matter-workspace none`, which takes no slug.